**Finding where a Claude Code subagent was defined**

A subagent's definition can be built into Claude Code, supplied by a plugin, or written as a custom agent in a settings source. Telemetry distinguishes these origins: `built-in` for the first, `plugin` for the second, and the name of the defining settings source for the third, with `userSettings` and `projectSettings` as examples. Claude Code places this value in the `agent.source` attribute of the `claude_code.subagent_completed` OpenTelemetry event.